A client named "Linux Bot" joins "my-session" with audio connected, unmuted and local video off in the Zoom plugin's session-join example for the Zoom Video SDK for Linux. Its names go in `sessionName` and `userName`, and a JWT goes in `token`. The media choices use `audioOption.connect`, `audioOption.mute` and `videoOption.localVideoOn`. If the client runs headless, `virtualAudioSpeaker` is filled in as well. All of these are fields of `ZoomVideoSDKSessionContext`.

```cpp
ZoomVideoSDKSessionContext ctx;
ctx.sessionName = "my-session";
ctx.userName = "Linux Bot";
ctx.token = "jwt-token";
ctx.audioOption.connect = true;
ctx.audioOption.mute = false;
ctx.videoOption.localVideoOn = false;
ctx.virtualAudioSpeaker = new VirtualSpeaker();  // headless
```